A request for 20 permissions of a Claude Enterprise custom role can come back with fewer than 20 rows and still report `has_more` as `true`. The cause is filtering: the Admin API omits any row for a feature the organization does not have enabled. A client that stops at the first short page could miss permissions, so it should keep paging while `has_more` stays `true`. This behavior applies to `GET /v1/organizations/rbac_roles/{rbac_role_id}/permissions`.